**`MCP_CONNECTION_NONBLOCKING` in Claude Code**

`MCP_CONNECTION_NONBLOCKING` set to `0` makes a non-interactive Claude Code session wait for MCP (Model Context Protocol) servers at startup. A separate wait exists that the variable doesn't control: in non-interactive mode (`-p`) without `--input-format stream-json`, Claude Code waits for servers that are still pending before the first turn, whatever the variable's value. That second wait has a longer deadline when `--mcp-config` is passed explicitly, with an exception for cached servers.

```bash
export MCP_CONNECTION_NONBLOCKING=0
```